Mei is new to sales and asks Claude to brief her on a prospect that Common Room knows little about. She expects a full document and receives a short one.

That is intended. The call-prep skill in the Common Room plugin has a template with Meeting Context, Company Snapshot (4–6 bullets), Attendee Profiles (3–4 bullets each), Signal Highlights (top 3 signals), Talking Points, Likely Topics / Objections to Prepare For, and Recommended Call Outcome. Only parts with real data are included.

The skill tells Claude never to invent deal context: no proposals, competitor comparisons, pricing, trial terms or objections that a tool call didn't return. With sparse data, meaning few properties returned, no activity or a null `sparkSummary`, Claude does not fill the template. It shows only what was returned plus any web findings, lists what is missing, and says what it can look up next.